Decagon CTO Ashwin Sreenivas said that Claude is "uniquely skilled at understanding and following intricate, multi-step processes with high accuracy." In Anthropic's Decagon case study, he added that Claude can navigate the nuanced business logic of each company's support processes while catching potential errors before they happen. Decagon is a customer support software platform that uses Claude to create AI agents for enterprises.